# Pre-Send Checklist for Required Fields in the Anthropic Go SDK

Code that fills `anthropic.MessageNewParams` from configuration can easily skip an assignment. The Anthropic Go SDK does not verify that required body or query fields were set, so any such check belongs in your own code. A forgotten field behaves in one of two ways, and each way needs a different test.

**1. Required primitives go out as zero.** A required `int64`, `string` or `time.Time` has the tag `api:"required"` with no `omitzero`, the `encoding/json` option that drops zero values. Leave `MaxTokens` unassigned and the request contains `0`. The Claude API can accept that number and respond with no output. Compare these fields against their zero value directly.

**2. Required maps, slices, string enums and structs disappear.** These kinds are tagged `omitzero` whether or not they are required, with `time.Time` as the one struct excluded from the rule. An unassigned `Model`, which is a string enum, is simply missing from the request.

**3. Use the helper for anything tagged `omitzero`.** `param.IsOmitted(any)` tells you whether such a field is present. It also works on the variant fields of a request union, a struct that holds one of several alternatives.

```go
import (
	"errors"

	"github.com/anthropics/anthropic-sdk-go/v2"
	"github.com/anthropics/anthropic-sdk-go/v2/packages/param"
)

func check(p anthropic.MessageNewParams) error {
	if p.MaxTokens == 0 {
		return errors.New("MaxTokens is unset and would be sent as 0")
	}
	if param.IsOmitted(p.Model) {
		return errors.New("Model is unset and would be left out")
	}
	return nil
}
```

Run a function like `check` before passing the parameters to `client.Messages.New`.